**Q: One of the operations on my MCP server takes ages, and users just stare at nothing while it runs. Can the server tell them what's going on?**

It can. The Model Context Protocol (MCP) supports real-time feedback for long-running operations, and you implement it with three pieces: context objects, logging callbacks, and progress reporting. Together they let feedback reach people while the slow operation is still under way. Progress notifications in particular are a way to improve the user experience, which is the problem you describe. For a guided implementation, the Claude Academy course "Model Context Protocol: Advanced topics" covers progress notifications under "Core MCP features." That course expects familiarity with async programming patterns and a basic understanding of MCP servers and clients.